Claude Haiku 5.5 rejects three things that code carried over from Claude Haiku 4.5 may contain: `budget_tokens`, non-default sampling parameters, and assistant prefill. Each returns a 400 on the Claude API. Remove the sampling parameters. In place of prefill, end `messages` with a user turn and use structured outputs. Replace the budget with adaptive thinking plus `output_config.effort`:

```json
{
  "thinking": {"type": "adaptive"},
  "output_config": {"effort": "medium"}
}
```